**Setting one default effort level across all models in Claude Code**

If you want every model to share a default reasoning effort in Claude Code, the user settings file is the wrong place for newer models: Opus 5.5, Sonnet 5.5, Haiku 5.5, Fable 5.2 and anything newer disregard the top-level value there. Four locations do work for all models: managed settings, project settings, local settings, and settings supplied through `--settings`. In any of them, the key to add at the top level is `effortLevel`:

```json
{
  "effortLevel": "medium"
}
```